With programmatic tool calling, the Claude API feature in which Claude calls tools from a script in a code execution container, only the final output of the code enters the context window. Large tool outputs are handled before that point. Claude's code filters them, aggregates them, or writes them to files. The feature needs the code execution tool at version `code_execution_20260120` or later and a supported model, for example Claude Haiku 5.5.